Rescore noise is the variation from scoring the same generated artifact repeatedly, and it can be far smaller than the variation between builds. One eval hill-climb on a Claude-powered app showed the gap. Rescore noise on the train mean was near ±1.4, while three builds from one unchanged prompt spanned about 7 points. Every edit in that climb had been compared against a single baseline build, so the loop could not tell any of the edits from the default prompt.